**`schema_compilation_rate_limit_exceeded` (Claude Messages API)**

`schema_compilation_rate_limit_exceeded` is an error code that the Claude Messages API returns with HTTP status 429. It means the request's JSON schemas can't be compiled now. The usual reason is that the organization reached its schema compilation limit. The caller retries after the time given in the `retry-after` header. `SchemaCompilationRateLimitExceededErrorDetails` is the type of the `details` object:

```json
{"error_code": "schema_compilation_rate_limit_exceeded"}
```